**Noise floor check in the minimum audit**

The noise floor check is one item in the minimum audit of an eval before its paid run. The noise floor is the variation in scores that appears without any real change to the Claude app, and it is taken from the pilot, the eval's trial run. The check sets that figure beside the size of the change that the developer hopes to see.